**Q: I enabled the push options in Claude Code's `/config`, yet Remote Control notifications reach my phone late, and my colleague's sometimes don't show at all. I'm on Android and she's on iPhone. Anything on the phone side?**

Both operating systems have settings that can interfere with Claude Code Remote Control pushes.

- **iOS**: Focus modes and notification summaries can suppress or delay pushes. Your colleague should check **Settings > Notifications > Claude**.
- **Android**: aggressive battery optimization can delay delivery. Exempt the Claude app from battery optimization in system settings.

It's also worth running `/config` in the terminal. If it shows **No mobile registered**, open the Claude app on the phone so it can refresh its push token.